**Export and import between computers (Claude for Government setting)**

**Export and import between computers** lets Claude for Government members export their Claude Desktop data to a zip file and import it on another computer. The zip file isn't encrypted. The setting is under **Product availability** on the admin portal's **Config** page, is off by default, and applies to Claude Desktop 6.6395.0 or later, so earlier versions ignore it.